**Q: Our team assumed we can't try a newly launched Claude model from Java until a `Model.*` constant ships for it. Is that right?**

No, you can use the model id directly. `MessageCreateParams.builder()` in the Anthropic Java SDK has a `.model(String)` overload that works for every model id:

```java
MessageCreateParams params = MessageCreateParams.builder()
    .model("claude-opus-5-6")
    .maxTokens(16000L)
    .addUserMessage("Name three uses for a hash map.")
    .build();
```

The typed constants on the `Model` class, in `com.anthropic.models.messages`, lag behind model launches. A recently released model may therefore have no constant yet, and its absence from `Model` doesn't stop you from requesting that model. Pass the id as a string, as with `"claude-opus-5-6"` above, and you aren't waiting on the constants at all.